**Runbook: finding the effort level for a request**

**Use when** you need to know which Claude effort level (the setting for how many tokens Claude spends on a response) suits a request. The method is a sweep, which sends the prompt once per level and compares tokens and time.

**Step 1.** Confirm that your model is one of the 19 supported: claude-fable-5-2, claude-mythos-5-2, claude-fable-5-1, claude-mythos-5-1, claude-fable-5, claude-mythos-5, claude-mythos-preview, claude-opus-5-6, claude-opus-5-5, claude-opus-5, claude-sonnet-5-6, claude-sonnet-5-5, claude-sonnet-5, claude-haiku-5-5, claude-opus-4-8, claude-opus-4-7, claude-opus-4-6, claude-sonnet-4-6 or claude-opus-4-5-20251101. Available levels differ among them.

**Step 2.** Start from this Anthropic Python SDK program, and remove levels that your model lacks.

```python
import time
import anthropic

client = anthropic.Anthropic()

prompt = (
    "A team of 6 engineers runs a monolith with 40 deploys a "
    "week. Should they split it into microservices? Give a "
    "recommendation in under 200 words."
)

for effort in ("low", "medium", "high", "xhigh", "max"):
    started = time.monotonic()
    response = client.messages.create(
        model="claude-opus-5-6",
        max_tokens=16000,
        output_config={"effort": effort},
        messages=[{"role": "user", "content": prompt}],
    )
    seconds = time.monotonic() - started
    details = response.usage.output_tokens_details
    thinking = details.thinking_tokens if details else 0
    output = response.usage.output_tokens
    print(f"{effort}: {output} output, {thinking} thinking, {seconds:.1f}s")
```

**Step 3.** Replace the microservices prompt, which is only a sample, with real requests from your app.

**Step 4.** Leave the other arguments alone during a sweep, so that effort is the single thing that varies.

**Step 5.** Compare the printed lines for output tokens, thinking tokens and seconds.

**Step 6.** Read Claude's answers as well. The program prints only numbers, so save the responses for review.